# Timeline of checks in the sample `code-quality` plugin

`code-quality`, the fictional standard example in the plugin-dev plugin's plugin-structure skill (repository anthropics/claude-plugins-official), defines two hooks in `hooks/hooks.json`. One applies before code is modified and the other before a task completes.

**Before a change: the `PreToolUse` hook.** Its matcher is `"Write|Edit"`, and it is declared with `"type": "prompt"` and `"timeout": 30`. The prompt directs Claude to verify that code meets the plugin's `code-standards` skill in three areas, and to suggest improvements if it falls short.

- *Formatting.* The skill indents JavaScript/TypeScript by 2 spaces and Python by 4, caps lines at 100 characters, keeps opening braces on the same line in K&R style, and puts spaces after commas and around operators.
- *Naming conventions.* Variables are camelCase in JavaScript and snake_case in Python. Functions are descriptive verb-noun pairs in camelCase, classes take PascalCase, constants take UPPER_SNAKE_CASE, and module file names take kebab-case.
- *Documentation.* Each function describes its purpose, its parameters with their types and its return value with its type, and public functions add example usage. Each module states its purpose, a public API overview, usage examples and dependencies.

**Before completion: the `Stop` hook.** This one runs a shell command instead of a prompt. Its matcher is `".*"`, with `"type": "command"` and `"timeout": 45`, and the command is:

```bash
bash ${CLAUDE_PLUGIN_ROOT}/hooks/scripts/validate-commit.sh
```

The variable `${CLAUDE_PLUGIN_ROOT}` gives a portable path to the script inside the plugin. A comment at the top of the script states its job: "Validate code quality before task completion".